**Q: Do Claude's Enterprise controls stop at the chat app? I figured a Google add-on would fall outside them.**

Three of them extend to the add-on. According to Anthropic's October 6, 2026 announcement, the Compliance API, customer-managed encryption keys, and OpenTelemetry audit export apply to the Claude for Google Workspace add-on too. The condition is the plan: Anthropic stated this coverage for Enterprise, even though the add-on itself entered public beta on all paid plans. The add-on is the product that places Claude in a sidebar next to a file in Google Docs, Sheets, or Slides, where it can read and change that file.